**Do disabled session tools also block other sessions' artifacts?**

*We put `mcp__session_info__list_sessions` in `disabledBuiltinTools` on Claude Desktop on third-party (3P). I figured that meant Claude couldn't open designs from other sessions anywhere, but someone just had it open one in a task. Is that a bug?*

No, that is the expected behavior. While `disabledBuiltinTools` lists `mcp__session_info__list_sessions` or `mcp__session_info__read_transcript`, the block on other sessions' work applies to chats. In a chat, Claude can't open the live artifacts, designs, and slide decks that other sessions made. In a task, Claude can still open them. One of the two names is enough to produce the block in chats.